**Where dropped managed settings entries are reported**

Dropped entries are the invalid parts of an organization's managed settings that Claude Code discarded during validation. They show up in three places. An interactive session opens a dialog at startup that lists the invalid entries. A non-interactive run with `-p` prints a summary to stderr. The `claude doctor` command lists each invalid entry together with its source and its field.